From his laptop at midnight, a developer times a reworked parking-garage help bot and gets quicker replies than the figure a colleague recorded on the office server last month. He is ready to announce an improvement.

That comparison is invalid under the rules of `/claude-api latency-optimize`. Claude API latency varies with traffic load and time of day, so a fresh timing is never set against an earlier number.

The valid method times the current setup beside the changed one within a single run. Both versions receive the same tasks, and both are called from the same client. Last month's figure plays no part. If the gap between the two versions then falls inside the noise, the ordinary scatter among timings, the verdict is "can't tell", which is reported as a result.